The "not tried" status never stands alone in the options table of a measured latency search on a Claude API workload: a reason has to accompany it. The table has a row for each lever (candidate change) looked at while many changes are weighed on an eval. Among the listed reasons, four concern the workload or the lever itself: "doesn't apply here", "not available", "already in the baseline" and "small expected gain". The baseline is the current setup.